**Q: What is the "supplier-caused flag" in Anthropic's claude-for-manufacturing plugin, and which skills use it?**

It is a handoff contract, a file that defines the shape of the data one skill emits and another consumes. The plugin lives in the anthropics/claude-plugins-official GitHub repository, and the contract is kept at `plugins/claude-for-manufacturing/shared/contracts/supplier-caused-flag.md`. The `root-cause-capa` skill emits the flag, and the `supplier-quote-request` skill consumes it. That handoff belongs to Chain 5, which the plugin names "supplier-caused escape to alternate source". An escape here means that nonconforming parts reached a customer. The contract is at version 2, and a payload states this in its own required field:

```yaml
contract_version: 2
```